An engineering lead is splitting a Zoom event listener into tickets for two junior developers. He needs to know which stages the listener goes through, from startup to shutdown, so that no stage is left without an owner.

The WebSocket connection guide in the Zoom plugin (`connection.md`, in Anthropic's knowledge-work-plugins repository) lays out a connection lifecycle of five steps:

1. Generate an access token using Server-to-Server (S2S) OAuth.
2. Open the WebSocket connection with that token.
3. Receive events in real time.
4. Handle disconnects and reconnect.
5. Close the connection when done.

The order matters because the token is a prerequisite: the connection in step two is opened with the token from step one. Steps four and five are easy to forget in a first prototype, so the lead gives reconnection and clean shutdown their own tickets.